At 50+ endpoints, an API is large enough that Anthropic's mcp-server-dev plugin advises against turning each endpoint into a separate MCP tool. The endpoints are kept in a catalog of actions described by `id`, `description` and `paramSchema`, and only two tools are registered: `search_actions` to discover actions and `execute_action` to run one. The `build-mcp-server` skill calls this arrangement the search + execute pattern.